**Q: Media state is stuck in my Zoom Video SDK Unity session. I assume that means my token is bad?**

The Zoom plugin's runbook points elsewhere. In the fast decision tree of the Video SDK Unity 5-Minute Preflight Runbook, found in the partner-built Zoom plugin in Anthropic's knowledge-work-plugins repository, stuck media state points to a listener binding or ordering issue, or to a permission or device problem. An invalid or expired token is listed for a different symptom, a join that fails immediately. On ordering, the runbook's lifecycle registers event listeners in the first step, together with initializing the SDK client or context, before the token is fetched and the session is joined.